A meal-kit company rebranded, and its GitHub repositories got new names. A developer who follows an outdated onboarding wiki gives Claude access to the recipe engine under the old name and receives this:

```text
an entry is a repository's former name; `details.current_names` gives the entry to send
```

Repository access is set on a Bundle through the Claude Tag API (beta; available to Claude Enterprise organizations only). The code here is `repository_renamed`, and its status is `400`. It is raised for an added entry, meaning one that isn't in the same list in a current read of the Bundle, when that entry is what a renamed repository used to be called.

There's no need to look up the new name on GitHub. The response carries it in `error.details.current_names`. The developer swaps the old entry for that name and sends the list again.